**How long it takes and what to bring**

Between site visits, a construction project coordinator has less than an hour free. She wants to know whether a training session will fit, whether it is a lecture or something she does herself, and whether she should prepare.

Anthropic's webinar "Building your first workflow with Cowork" runs 45 minutes, so it fits her gap. It has two parts. First comes a live build-along, in which a personal weekly digest is built from scratch; that digest pulls together a person's priorities, calendar and updates for the week. Q&A follows the build.

On preparation, Anthropic says the session "will be most valuable if you come with connectors ready to connect!" Connectors are one of the Cowork basics that the webinar explains, alongside skills and plugins. The coordinator's one task beforehand is to have hers ready.